**Handover letter to the next maintainer of a Claude Sonnet 5 batch job**

Hello Priya,

You are inheriting the nightly job that tags product reviews. It sends its requests to Claude Sonnet 5 (`claude-sonnet-5`) through the Message Batches API on the Claude API. Four links have answered nearly everything I was asked this year.

Finance asks each quarter how the estimate was built. I take the batch discount from the full price list, https://platform.claude.com/docs/en/about-claude/pricing. Claude Sonnet 5 lists at $2 per million input tokens and $10 per million output tokens, and the Batch API discount is 50% on both, which gives $1 and $5.

Our manager asks whether the model is still supported and for how long. The "Model deprecations" page, https://platform.claude.com/docs/en/about-claude/model-deprecations, settles both halves of that question, since it states lifecycle status and retirement commitments for every Claude model. Claude Sonnet 5 is Active (legacy), with retirement not sooner than June 30, 2027. Claude Sonnet 5.6 is the current Sonnet model, and we should consider migrating to it.

Before you edit the model string in our configuration, read "Model IDs and versioning" at https://platform.claude.com/docs/en/about-claude/models/model-ids-and-versions. It explains model IDs along with aliases and pinned snapshots.

Product managers sometimes try prompts on claude.ai and ask which system prompt Claude Sonnet 5 runs with there. Anthropic publishes it at https://platform.claude.com/docs/en/release-notes/system-prompts/claude-sonnet-5. That text is the system prompt the model uses on claude.ai and in the Claude apps.

One warning for when you change request settings: setting `temperature`, `top_p`, or `top_k` on Claude Sonnet 5 returns a 400 error.

Good luck,
Martin